`IZoomVideoSDKShareHelper`, obtained with `sdk->getShareHelper()`, is the singleton that controls your own screen share in the Windows Zoom Video SDK. It begins a share with `startShareScreen(monitorId)` and ends it with `stopShare()`. A remote user's share goes through a different object: the Zoom plugin's video-sdk skill, in Anthropic's knowledge-work-plugins repository, subscribes to it inside the `onUserShareStatusChanged` delegate callback, using the `IZoomVideoSDKShareAction*` passed to that callback.

```cpp
IZoomVideoSDKShareHelper* shareHelper = sdk->getShareHelper();

// Use (start YOUR share)
shareHelper->startShareScreen(monitorId);
shareHelper->stopShare();

// Subscribe to REMOTE share (in callback)
void onUserShareStatusChanged(..., IZoomVideoSDKShareAction* shareAction) override {
    shareAction->subscribeWithView(hwnd, aspect);
}
```